Zero data retention (ZDR) is unavailable for Claude Managed Agents (beta) in all but one case: self-hosted Managed Agents under Legacy ZDR. A Managed Agents session is a stateful resource, and its transcript, the record of the conversation between the agent, its tools and the user, is kept until you delete it. A session going idle doesn't remove that record.